A support handoff raised in web content reaches native iOS code, in the partner-built Zoom plugin's virtual-agent example, through one name used twice: `support_handoff` is both the window event and the message handler under `window.webkit.messageHandlers`. Only `e.detail` is sent, serialized as JSON, not the entire event object.

```javascript
window.addEventListener('support_handoff', (e) => { window.webkit.messageHandlers.support_handoff.postMessage(JSON.stringify(e.detail)); });
```

The Swift string holding this listener for injection is called `handoffScript`.